**The label shown with the connector's name**

The text that Claude displays together with a connector's name for an MCP App entry point is under the developer's control. It has two rules: a maximum length of 60 characters, and no use of the names Claude or Anthropic. This label comes from the `title` of the tool marked as a global entry point, which is why that tool should always have one. A tool whose `name` is `open_studio` might use `Example Studio` as its `title`.